**Q: Unit tests pass on my modified copy of Claude Code Action, but I want to see it run for real on GitHub before I submit anything. How do I try it in an actual workflow?**

The contributing guide for anthropics/claude-code-action describes two steps for testing in a real GitHub Actions workflow. Create a test repository, and then use your own branch as the action source in that repository's workflow:

```yaml
uses: your-username/claude-code-action@your-branch
```

In that line, `your-username` stands for the account that holds your fork, and `your-branch` stands for the branch that holds your changes. The test repository's workflow then runs your version of the action. If something goes wrong, the guide says to check the GitHub Actions logs for runtime issues.